A commit that adds something new to the anthropics/claude-cookbooks repository follows the shape `feat(scope): add new feature`. Bug fixes look like `fix(scope): fix bug`, documentation changes like `docs(scope): update documentation`, and lint or formatting work like `style: lint/format`. This message style is called conventional commits. The branch that carries the work is named after its author and the feature, as `<username>/<feature-description>`. Both conventions come from the Git workflow in the Claude Cookbooks CLAUDE.md.